**A customer's reaction to Campfire's bank reconciliation**

Campfire's Claude-powered bank reconciliation functionality, which parses bank statements and identifies discrepancies, drew a strong response from one customer in Anthropic's case study on the accounting software provider. That customer was moved to tears while describing the functionality as "life-changing" and noted that it eliminated work that had previously consumed 80% of their bandwidth.